**Package installs failing in a Claude Code cloud setup script**

*The setup script for my Claude Code cloud environment dies on the package install step, though the same install is fine on my laptop. What should I check?*

Look at the environment's network access level, the setting that determines a cloud session's internet access. A package install fails when its registry isn't within that level, and this is a common reason for a setup script to fail.

Two settings matter here. **None** blocks the public registries of package managers. **Limited** with **Allow package managers** checked covers most package managers, though "most" doesn't mean all, so confirm that your registry is allowed. After correcting the access level, start a new session so the setup script runs again.